Only clients on the server's own machine can reach the API of a self-hosted Claude Managed Agents server that still has its default listening address. The reason is the default binding, `127.0.0.1` on port 8400. All API requests arrive on that single address and port. When applications or workers on other hosts have to connect, or when a port other than 8400 is wanted, the setting to edit is `server.addr`.